Polling each job's status every minute and looking for a value like "failed," a school scheduling app never finds one, even on days when timetable generation went wrong. Claude Managed Agents has no error status. A session, one stateful interaction with an agent, has four status values: `rescheduling`, `running`, `idle` and `terminated`. Errors surface as `session.error` events in the session's event stream. The developer adds a reader for that stream and logs each `session.error` event as it arrives. Status polling still says where a session is in its lifecycle, but it is a poor error detector. Even `terminated` covers both completion and an unrecoverable error, and the session has to be fetched to tell which one occurred.